A client paging through Workspace members on the Claude API has to know when to stop making requests. The List Workspace Members response answers this with a true-or-false value telling whether further results lie in the direction the request was paging. While it is `true`, another page can be requested; once it is `false`, nothing more remains in that direction. The field carrying this signal is `has_more`.